With an agent ID in `AGENT_ID` and an environment ID in `ENVIRONMENT_ID`, you are two `ant` CLI commands away from talking to an agent on self-hosted Claude Managed Agents. The first starts a session and prints its ID, which the shell stores in `SESSION_ID`. The second uses that ID to open a chat in your terminal. These are `ant beta:sessions create` and `ant beta:sessions connect`:

```bash
SESSION_ID=$(ant beta:sessions create --agent "$AGENT_ID" \
  --environment-id "$ENVIRONMENT_ID" --transform id --raw-output)
ant beta:sessions connect "$SESSION_ID"
```